Per-request checking of user profile IDs happens on only some of the cloud platforms that offer Claude. The ID attributes a request to an end customer, and the platform that receives the request determines how it is checked. Amazon Bedrock and Claude Models on Google Cloud (Google managed), for example, reject a malformed ID with a `400` (Amazon Bedrock on requests that can carry one), yet a successful response there doesn't confirm that the ID matches one of your user profiles.